**`GET /v1/memory_stores/{memory_store_id}/memories/{memory_id}`**

This endpoint fetches a single memory and responds with its full content. It belongs to memory stores, a beta feature of Claude Managed Agents that lets an agent carry information from one session to the next. Both identifiers go in the path: the store's ID first, then the memory's ID. The Python SDK takes the memory ID as a positional argument and the store ID as a keyword, and the text arrives in the `content` field. Below, `mem` and `store` are existing memory and store objects.

```python
retrieved = client.beta.memory_stores.memories.retrieve(
    mem.id,
    memory_store_id=store.id,
)
print(retrieved.content)
```